Two tools with file-related names, `file_store` and `file_validate_text_tags`, form the smallest group in an e-signature plugin for Claude, which also has six tools for documents and six for templates. That plugin is SignWell. The Claude marketplace on claude.com presents it as a Model Context Protocol (MCP) server for creating, sending, tracking, and managing SignWell documents and templates.